No reservation is booked, cancelled or changed with a travel provider, and no card is charged, when Claude edits a trip through this travel plugin. The edits stay inside the itinerary: starting a new trip, adding or revising items, inviting companions and matching travelers to particular plans. The plugin is Tineo, listed in the Claude marketplace, and it works only for people who have a Tineo account.